Settings screens tend to outlive the models they were built for. A tool that writes captions for real-estate photos still shows agents a "creativity" slider and two advanced boxes, and the backend copies those three values into `temperature`, `top_p` and `top_k` on every call. The team is now moving caption writing to Claude Haiku 5.5, which accepts text and images as input and returns text.

None of those three values belongs in a request to `claude-haiku-5-5`. Anthropic's guidance for Claude Haiku 5.5 is to omit `temperature`, `top_p` and `top_k`. That covers all three, so removing the slider while still sending `top_k` is an incomplete fix. The team should strip the fields from the code that builds the request and retire the controls from the screen. Wishes about caption style can be written into the prompt itself.